The `retrieve` method under `client.skills` in the Claude Python SDK looks up one Agent Skill by its `skill_id`. On the returned object, `latest_version_id` gives the ID of the newest version, `created_at` gives the creation time, and `display_name` gives the display name.

```python
client = anthropic.Anthropic()

skill = client.skills.retrieve(skill_id="skill_01AbCdEfGhIjKlMnOpQrStUv")

print(f"Skill: {skill.display_name}")
print(f"Latest version: {skill.latest_version_id}")
print(f"Created: {skill.created_at}")
```